Why did Claude pick the spreadsheet tool instead of the search tool? An operations developer at a catering company wants to answer that by exporting a colleague's Cowork session and reading Claude's reasoning beside the list of tools it was offered.

The export comes from the session endpoints of the Compliance API on Claude Enterprise, called with a Compliance Access Key that carries `read:compliance_user_data`. Neither item is in the result. No session transcript includes thinking blocks (Claude's reasoning) or tool definitions (the descriptions of the tools made available). This holds for local sessions on users' machines and for remote sessions in the cloud.

The developer can still reconstruct the visible sequence. Transcripts carry user prompts, assistant text output, and tool calls and results. Each `tool_use` input and each `text` entry in a `tool_result` is truncated to 10,000 bytes by default, with up to about 1 MiB each available on request.